`cma-with-egress` and `cma-with-repositories` are placed ahead of the worker's command in a custom sandbox image for self-hosted Claude Managed Agents:

```bash
cma-with-egress cma-with-repositories ant beta:worker run ...
```

`cma-with-egress` points the session's tools at the egress gateway if the server runs one, and `cma-with-repositories` clones the session's repositories. You can skip writing this command line when the image runs `kubernetes/sandbox/worker.sh` from the release archive, since that script already launches the worker with both in front.